# Choosing a permission mode for a `claude -p` run

Claude Code runs non-interactively when you add `-p` to the `claude` command. One way to grant permissions in such a run is to name individual tools with `--allowedTools`. The other is to set a baseline for the whole session with `--permission-mode`, which accepts a permission mode such as `auto`, `dontAsk`, or `acceptEdits`.

**Choose `auto` if you want most actions reviewed, but not by you.** With `--permission-mode auto`, a classifier looks at most actions in your place.

**Choose `dontAsk` for a locked-down CI run.** Claude Code denies every call that would otherwise raise a permission prompt. Two qualifications apply. A mod that you installed can still approve some of those calls. And although most calls covered by your `--allowedTools` entries still run, some are denied anyway.

**Choose `acceptEdits` when the job is mainly file changes.** Claude writes files without a permission prompt, and Claude Code auto-approves common filesystem commands such as `mkdir`, `touch`, `mv`, and `cp`. Certain actions are never auto-approved by any mode, and `acceptEdits` does not lift that restriction. Network requests and shell commands outside the read-only command set still require an `--allowedTools` entry or a `permissions.allow` rule.

A lint cleanup suits `acceptEdits`:

```bash
claude -p "Apply the lint fixes" --permission-mode acceptEdits
```

| Situation | Value for `--permission-mode` |
| - | - |
| A classifier should review most actions | `auto` |
| Calls that would prompt should be denied | `dontAsk` |
| File writes and common filesystem commands should go through | `acceptEdits` |